**I've been assuming the Fiscal.ai plugin for Claude only does stock prices. Right?**

No, prices are just one of the areas it covers. According to its Claude marketplace listing, the Fiscal.ai plugin includes a component named `fiscal`, which uses the production Fiscal.ai MCP for source-linked data and research on public companies. Alongside prices, the listing says `fiscal` covers company discovery, filings, financial statements, segments and KPIs (key performance indicators), capitalization and ratios. Someone researching a listed business could therefore turn to `fiscal` for its filings, statements or segment figures as well as its prices.